Transactions in Banking, Credit Card, Pay Later, Invest, and Crypto accounts are each matched by a separately named tool when Claude is connected to OnePay:

```
get_banking_transactions
get_credit_card_transactions
get_pay_later_transactions
get_invest_transactions
get_crypto_transactions
```

Every name joins the prefix `get_`, the account type, and the word `transactions`. All five appear in the tool list for the OnePay integration in the Claude marketplace.